**Q: One component is being replaced across all our bills of materials. Am I right that Katana's Claude plugin can swap it everywhere at once?**

Yes, according to the Claude marketplace listing for Katana Cloud Inventory, which is inventory management software for product businesses. Swapping a component in every BOM (bill of materials) is one of three examples that the listing gives under "Change things in bulk." The other two are restructuring a catalog and posting a stocktake's adjustments in one go, where a stocktake is a count of the stock on hand. One condition from the same listing applies to edits like yours: each user can only change what their Katana permissions allow.